Subtitles for a video-captioning tool are written by Claude. Its developer recently let customers log in with their Claude accounts, and he now sketches a follow-up: once a customer has approved the login, run that customer's caption jobs on their behalf and at their expense.

The approval doesn't stretch that far. Signing in with Claude, the beta feature he integrated, covers login only. When a user approves a sign-in, the app gains no ability to use Claude on that user's behalf, and no ability to bill them. It receives a signed ID token with the approved identity details. For customers to pay for the Claude usage inside the captioning tool, Claude Platform offers Linked billing, which is a separate feature. His plan therefore needs two pieces of work: the login he already has, and Linked billing.